Software sometimes has to provision a Claude Managed Agents agent on its own, as part of program logic. For a definition that a person edits over time, the preferred form is a file synced with the `ant` CLI command `ant apply`. For the programmatic case there is an in-code equivalent of that file workflow, the SDK call `agents.create()`, which is made once per agent with the agent ID stored for later sessions.